**Comparison: calls to action across five kinds of content**

Anthropic's marketing plugin includes a content-creation skill that varies both the wording and the position of a call to action (CTA) by context. The table sets its sample CTAs beside the placement rule it gives for that context, where it gives one.

| Context | Sample CTAs | Placement |
|---|---|---|
| Landing page | "Start free trial" / "Get a demo" / "See pricing" | Above the fold, so users do not have to scroll to act |
| Email | "Read the full story" / "Claim your spot" / "Reply and tell us" | After establishing value, not in the first sentence |
| Blog post | "Read our complete guide to [topic]" / "Subscribe for weekly insights" | At the end, once the reader's trust is earned |
| Social media | "Drop a comment if you agree" / "Save this for later" / "Link in bio" | None in the placement list |
| Case study | "See how [product] can work for your team" / "Talk to our team" | None in the placement list |

The contrast lies in timing. A landing page shows its CTA immediately, while emails and blog posts make the reader's benefit or trust come first.

Two further placement rules are not tied to one row. The skill allows a CTA in-line within content when it is contextually relevant, for instance where a related guide is mentioned. It also has long-form pages repeat their primary CTA at the bottom.

The skill's wording principles apply to CTAs in general. It favours action verbs ("Get", "Start", "Download", "Join", "Try", "See") and copy that says specifically what happens next, which is why it prefers "Start your free trial" to "Submit".